**Recovering from a truncated response while Claude uses tools**

Suppose an application sends a Claude Messages API request with tools and `"max_tokens": 1024`, and the response ends before Claude has finished. If the output ran into the token limit, the remedy is to send the request again and allow more room, for example by raising 1024 to a larger number. The sign of this case is in the response's `stop_reason` field, which holds the value `max_tokens`.